`tres-import-contacts`, a skill in the TRES Finance plugin for Claude Code, gives Claude a rule for errors during an address book import. If a GraphQL mutation fails for a specific address, Claude is told to log the error and continue with the next row. The whole import is not stopped, and all failures are collected for the summary presented at the end.